**Q: I figured each subagent in Claude Managed Agents gets its own sandbox, so I'd have to copy files over to it. True?**

That's mistaken. In a Managed Agents (beta) multiagent session, every agent uses the same sandbox, the same filesystem and the same vault credentials. The lead agent and its subagents all work on one set of files.

The isolation is in the context. Each agent runs in a session thread of its own, which is a context-isolated event stream holding that agent's conversation history. A code-review subagent therefore shares the lead's filesystem while keeping a history separate from the lead's and from other subagents'.